Keeping a Claude Managed Agent to a specific set of sites or APIs usually requires two controls, because the sandbox and the web tools are restricted separately. For bash, curl and SDKs running in the sandbox, the environment takes `networking: limited` plus `allowed_hosts`, along with `allow_mcp_servers` / `allow_package_managers`. Those environment settings have no say over `web_search` or `web_fetch`. According to Anthropic's launch-your-agent skill, the web tools are confined through their own entries in the toolset's `configs`, using `allowed_domains` or `blocked_domains`.